**We see refused role attempts and small writes under `verify/` in our EFS bucket. Should I be worried?**

That matches what Anthropic's checks do. "Test setup" in the Claude Console, and the later checks on an Enterprise Frontier Safeguards (EFS) bucket, read the bucket's configuration and try the IAM roles from the CloudFormation stack. Some of those tries are supposed to be refused, so a denial during a check doesn't by itself signal a fault. The checks also write, read and delete one small test object under `verify/` or `safeguards-data/verify/`. The check for transcripts uses its own location, writing and deleting one object under `transcripts/test-setup/`.